**Which specific systems did Lovable's CTO cover at Code with Claude? I care about how they handle bad code and new models.**

Fabian Hedin, Lovable's Cofounder and CTO, addressed both concerns in the Code with Claude session "How Lovable vibecodes production software at scale". For bad code, he covered a fleet-learning layer whose job is catching coding mistakes. For new models, he covered an eval loop, a cycle of evaluations that gates every model release. Lovable built both systems in order to run Claude reliably at consumer scale. A third topic in the session was how to keep Lovable itself improving.